An auction house stores lot photographs and condition reports on its website. A developer drafting catalogue entries with Claude considers two shortcuts: pointing Claude at each item's web address, or uploading every report once and referring back to it later. The project uses Amazon Bedrock's `bedrock-runtime` endpoint, where Claude is reached through the `InvokeModel` and `Converse` APIs.

Both shortcuts are ruled out on this endpoint. URL sources are not supported for images or for documents, so a link to a photograph or a report cannot serve as the input. The Files API is not supported either, which removes the upload-once option. The restriction concerns these two input sources. PDF support itself is available on Bedrock through both the Converse API and the InvokeModel API, so the reports remain usable when supplied without a URL source or the Files API.